**Scope and start of "Replace the CA of your server certificate"**

"Replace the CA of your server certificate" covers Claude Enterprise MCP tunnel installs for which you supplied the server certificate. On Helm that means `serverCertSecret` in the values, and every `kubectl apply` or Kustomize install uses it too, with the Helm steps. Preparation precedes it: OpenSSL 3, access to each install, an Owner, and room for one more certificate authority (CA) under the tunnel's limit of two. For `helm upgrade`, the chart version and digest are also needed. Step one records the old CA's fingerprint.